**End-to-end evaluation in the Claude Cookbook RAG guide**

The end-to-end evaluation in the Claude Cookbook's Retrieval Augmented Generation guide (published July 2, 2024) scores the final answers of a RAG system, which answers questions from retrieved documents. A judge model compares each Generated Answer with a reference Correct Answer over 100 questions. In the recorded run, Claude 3.5 Sonnet was the judge and Claude 3 Haiku wrote the answers. Each judgment holds reasoning in `<explanation>` tags and a `true` or `false` verdict in `<is_correct>` tags:

```xml
<content>
<explanation>The Generated Answer is correct. ...</explanation>
<is_correct>true</is_correct>
</content>
```